**Q: I moved `command` entirely into the per-OS overrides to keep things tidy, and now the local server is gone on some devices. What happened?**

Those devices are probably on versions that drop the entry. Older versions of Claude Desktop on 3P ignore `platformOverrides`, the per-operating-system settings of a `managedMcpServers` entry, and use the entry's own values. Those versions, and some later ones too, drop a local (`stdio`) entry that has no `command` of its own.

Until every device is updated, put the Windows values in the entry itself and override them for the other systems:

```json
{
  "name": "local-tools",
  "transport": "stdio",
  "command": "C:\\example\\server.exe",
  "platformOverrides": {
    "darwin": { "command": "/opt/example/server" },
    "linux": { "command": "/opt/example/server" }
  }
}
```